**Q: I'm new to this. Our team has Claude Code go through a launcher, and I can't tell which command it's really using. Where do I look?**

Open Claude Code and run `/status`. Its Self-exec entry displays the resolved launch command, which is the place to check how your `CLAUDE_CODE_PROCESS_WRAPPER` environment variable (the one that names the launcher) has been applied. `/status` also warns you if the background service that is currently running, the process that hosts background sessions, doesn't match that launch command.

If you would rather check from a shell, run:

```sh
claude daemon status
```

Either one is a suitable first step when diagnosing a launcher problem.